Four values identify the key in the `gcloud kms keys update` command that labels an existing Google Cloud KMS key for use as a Claude customer-managed encryption key (CMEK): the key name, `--project`, `--location` and `--keyring`. After the organization label is on, key creation is skipped and you continue with the access grant for Anthropic's service account. All four values can be read from a single string, the key's full resource name, which has this format:

```text
projects/<your-project-id>/locations/<region>/keyRings/<your-keyring-name>/cryptoKeys/<your-key-name>
```